**Engineering ticket: add a prefix check canary to the Python test suite**

**Background.** Our service uses preserved thinking on the Claude API. A thinking block fails the prefix check if content before it changes, and we have never seen our test catch that. This ticket adds a canary session that must trip the test.

**Requirements**

- Run the session through our own code, against a model with preserved thinking (`claude-opus-5-6`).
- Send the beta header and `"drop_block"` on each request.
- Choose prompts that make Claude think. Adaptive thinking lets `claude-opus-5-6` skip thinking on an easy prompt, so assert that the first response has a `thinking` block.
- Change something on purpose: a `system` prompt on the third request only.
- Treat only the reason `prefix_binding_mismatch` as a failure. Don't require an empty `input_transformations` array, since `model_binding_mismatch` or `organization_binding_mismatch` entries are expected after a model switch.

**Sketch of one turn (Python SDK)**

```python
import anthropic

client = anthropic.Anthropic()

def run_turn(messages, text, is_last):
    messages.append({"role": "user", "content": text})
    response = client.beta.messages.create(
        model="claude-opus-5-6",
        max_tokens=16000,
        thinking={
            "type": "adaptive",
            "block_binding": {"prefix_mismatch_behavior": "drop_block"},
        },
        system="Answer briefly." if is_last else anthropic.omit,
        messages=messages,
        betas=["thinking-binding-controls-2026-08-01"],
    )
    messages.append({"role": "assistant", "content": response.content})
    entries = response.input_transformations or []
    return [
        e.path for e in entries
        if e.type == "thinking_dropped" and e.reason == "prefix_binding_mismatch"
    ]
```

`anthropic.omit` keeps `system` out of every turn but the last. The filter covers `thinking_dropped` alone because the setting is always present here.

**Acceptance.** On the third call, `run_turn` returns the paths of the thinking blocks that sit after the change. If the list is empty, check that `messages` holds a thinking block before blaming the test.